Tracing an audit trail and finding a transaction from its number are two accounting tasks that can be handled inside a Claude conversation. The record tools on offer are `search_records`, `save_record`, `get_record_by_number`, `get_record_detail`, `get_record_history` and `get_related_records`. The plugin that provides them is DualEntry, and its page on the Claude marketplace says that the lookup by number works for any transaction.